Copies spawned from a `{"type": "self"}` roster entry in Claude Managed Agents (beta) match the coordinator, the agent that delegates, in three respects: they use its model, its system prompt and its tools. One ability is withheld, since a copy cannot delegate further. A coordinator on `claude-opus-5-6` with `web_search` enabled therefore produces copies that also run on `claude-opus-5-6` and can also search, but each copy has to finish its sub-task without handing any part of it on.